In the Prior Authorization Review Skill (anthropics/healthcare on GitHub), the Intake & Assessment subskill collects a prior authorization request's details: member, service, provider and clinical documents. It extracts structured clinical data from the documentation, maps the clinical evidence to coverage policy criteria, performs a medical necessity assessment, and generates a recommendation of APPROVE, DENY or PEND. According to the skill's README, recommendations are drafts that require human review, and in default mode the AI recommends only APPROVE or PEND, never DENY; the decision logic is configurable in `rubric.md`.